List, create, update, and replace-secret requests for Claude API organization webhooks (beta) can fail beyond the endpoints that depend on the default workspace's customer-managed encryption key. An endpoint depends on the key once the key encrypts any of its values. While Anthropic can't use the key, listing fails entirely if even one endpoint depends on it. Creating, updating, and replacing a secret usually fail for all endpoints. The error is usually a `500`.